INC-2038.md, found at test-fixtures/corpus/threads/INC-2038.md in Anthropic's oncall-kit GitHub repository, is a made-up incident thread used as a test fixture, and its heading says so: "FICTIONAL — test fixture". Dated 2026-06-08, it imitates an incident channel. An alerts-bot message reports `deploy-lag` firing, an engineer named Priya Shah acknowledges it, lists her investigation steps (error rate by release tag, a diff of the release against the previous one, canary results), names a root cause of deploy lag on the staging branch overnight, records an auto-recovered fix, and closes with a resolution note at the +11m mark.